A freelance developer has agreed to build an app that runs inside Zoom for a tutoring business, and she does not want to read the whole Zoom documentation tree before writing any code. She works with Claude and wants a list of the available calls grouped by purpose.

The Zoom plugin covers this. It is a partner-built Claude plugin in the anthropics/knowledge-work-plugins GitHub repository, meant for planning, building and debugging Zoom integrations. Among its skills is zoom-apps-sdk, whose API reference sits at `references/apis.md`. That file lists the methods of the `@zoom/appssdk` package by category, including Initialization, Context, Authorization, Meeting Action, UI, Media, Communication and Layers APIs. To find out who the current user is, she looks under Context. To start a cloud recording, she looks under Media.